Four hundred employees at an architecture practice are about to get Claude on their computers, some running Windows and some macOS. Endpoint administrator Hye-jin has drafted an email with install steps and a list of settings that everyone should copy by hand. She also wants a say in which add-ons people can use.

Claude Desktop supports enterprise deployment on both Windows and macOS via MDM (mobile device management, the tooling IT uses to manage company devices centrally). Hye-jin can roll out the app through MDM and drop the email. Managed configuration lets IT handle the settings centrally, which replaces her copy-by-hand list. Extension allowlists address her last concern: an allowlist names the desktop extensions that are permitted.